**Q: Does the Claude Security plugin's default attack surface check care about smaller things like debug endpoints and version banners, or only parsers?**

It covers those as well. The Default Attack Surface Reduction stage of the attack-surface-analysis skill, in Anthropic's Claude Security plugin for Claude Code, includes these among the candidate patterns Claude checks:

- Redundant authentication channels: alternate login or credential mechanisms that default functionality never exercises.
- Enumeration paths, especially several routes to the same identity or metadata.
- Administrative and diagnostic conveniences reachable by default, such as debug endpoints and in-application file editors.
- Fingerprinting emitters: version strings and metadata that the application volunteers.

All are checked as possible cases of code that is reachable in the default configuration but unused by any default functionality.